**Making a tool change reviewable for a radio station's agent**

A community radio station defines its cloud setup in Terraform, and a volunteer engineer wants the playlist-sorting agent's online abilities removed through an ordinary code review. With the Terraform provider, an agent for Claude Managed Agents (beta) is an `anthropic_beta_agent` resource, and its built-in toolset goes in the `tools` argument:

```hcl
tools = [
  {
    agent_toolset_20260401 = {
      configs = [
        { web_fetch = { enabled = false } },
        { web_search = { enabled = false } },
      ]
    }
  },
]
```

The shape differs from JSON. There, an entry reads `{ "name": "web_fetch", "enabled": false }`. In Terraform, the tool's name is the key, and the toolset's name `agent_toolset_20260401` is a key as well. This block disables URL fetching and web search, and the other six built-in tools stay enabled by default.